At a climate research lab, the data scientists already log in with the gcloud CLI each morning, though the writers on staff have never opened a terminal. Kofi is connecting Claude Desktop to Claude Models on Google Cloud (Anthropic managed) and must decide how people authenticate.

The Enterprise Admin Console, which hosts Claude Desktop 3P settings, gives two routes in **Credential kind** on the **Connection** page.

In-app Google sign-in uses **Interactive sign-in** and requires Claude Desktop 19.28495.1 or later. Kofi enters a **Google OAuth client ID** and **Google OAuth client secret** from the lab's own Desktop-app OAuth client.

The gcloud CLI route uses **Cloud vendor profile**. Leaving **GCP credentials file path** empty makes the app use each user's gcloud sign-in.

If Kofi picks in-app sign-in, he first confirms that devices run a new enough release.